A tutoring company wants its lessons, which are ordinary Zoom meetings, to appear inside its own branded web page. The lead developer has heard of Zoom's Video SDK and assumes that is where to start. The `zoom-meeting-sdk-web-component-view` skill in the partner-built Zoom plugin for Claude points elsewhere. It calls itself the correct web skill for a "custom UI around a real Zoom meeting", and it gives Claude this rule: "Do not route to Video SDK unless the user is building a non-meeting custom session product."

The deciding question is whether a real Zoom meeting sits underneath. The tutoring lessons are real meetings, so the fit is Meeting SDK Web Component View. The Video SDK route applies only to a custom session product that is not a meeting.